Kubernetes Operations, the example skill in the enterprise-devops sample plugin from plugin-dev (anthropics/claude-plugins-official), covers high memory usage and frequent restarts in its troubleshooting guide. For memory, it checks `kubectl top pods` for pods near their memory limit, then increases limits or optimizes the application. For restarts, it checks `kubectl get pods` and `kubectl logs <name>` for liveness probe failures or OOMKilled, then adjusts health checks or increases memory.

```bash
kubectl top pods
kubectl get pods
kubectl logs <name>
```